**Parameters of Remove Federation Rule Workspace**

Remove Federation Rule Workspace, in the Claude API, takes two path parameters, both strings. `federation_rule_id` is the ID of the workload identity federation rule, and `workspace_id` is the ID of the workspace to disable the rule for. They appear in the URL in this order:

```
DELETE /v1/organizations/federation_rules/{federation_rule_id}/workspaces/{workspace_id}
```

The endpoint also accepts an `anthropic-version` header, which is an optional string.